The `@claude steward` comment is how you test Claude's PR Steward on a bot listed in `.claude/skills/steward/SKILL.md`, once the repository's **Steward** option is **On** or **On (including drafts)**. Post it from an account with write access on an open pull request from the bot that isn't a draft and has auto-merge off. The `claude-pr-steward-watching` label and a comment headed **Claude PR Steward** appear. If the repository had no `steward:` block until now, first wait up to an hour after the block reaches the default branch.